The footing check in the ap-processor skill, from Anthropic's Small Business plugin, tests whether a bill's line items plus tax plus freight equal its total. If they do not, the skill tells Claude to report the mismatch and give both figures. The skill says such a mismatch usually means a line was cropped out of a photo, which it calls "exactly the case where a plausible-looking guess does the most damage."